**What do users actually see in Claude Desktop when the grace period after a config change runs out? Will it restart in the middle of a running task?**

The grace period is `relaunchEnforcementHours`, the managed-configuration key for how long users can keep working after a change that needs a restart (24 hours when unset). When that time is up, a restart dialog blocks the app. Claude Desktop then restarts by itself after 2 minutes with no activity and no running task, so the automatic restart waits while a task is running.

Users do not always get a countdown first. When an MDM (device management) profile that sets more than app-behavior keys first reaches a running app, the restart dialog can show with no countdown.